Most beta names on the Claude API read as a few hyphen-joined words and then a four-digit year, a two-digit month and a two-digit day marking the beta's release. Recognizing the shape helps when reading a request's `anthropic-beta` header, where experimental features are switched on. It is not a safe recipe for building a name, because the shape is customary and only the documented string should be sent. Written as a template, the convention is `feature-name-YYYY-MM-DD`.